**When I list vault credentials on the Claude API, where would I look to find the MCP server address for a credential?**

Look inside the credential's `auth` object. In the example response for the beta List Credentials endpoint, `GET /v1/vaults/{vault_id}/credentials`, that object has two fields: a `type` of `"static_bearer"` and an `mcp_server_url` holding the MCP server's URL.

```json
"auth": {
  "mcp_server_url": "https://example-server.modelcontextprotocol.io/sse",
  "type": "static_bearer"
}
```

Keep the nested `type` separate from the one on the credential itself: in that same example, the outer `type` is `"vault_credential"` and the `type` within `auth` is `"static_bearer"`. This is the shape shown for one `static_bearer` example credential.